**Decision guide: does PDF Token Saver fit the task?**

PDF Token Saver is a plugin for Claude in the claude.com marketplace. One of its components, `pdf-token-saver`, has a description that spells out when it applies. The cases below match common situations against that description and the plugin's listing.

**You have a link to one PDF.** It applies. The component's description says to use it for every link to a PDF.

**You have links to several PDFs.** It applies here as well. The description's wording is "one or several," and the listing names several PDFs at once among the plugin's purposes.

**The document is an attached scan.** Both texts cover this case: the listing includes attached scans, and the component's description says to use it to read one.

**The document is a paper or a long report.** Reading a paper or report is one of the component's stated jobs. The listing specifically mentions long reports with page numbers.

**You want a summary, or an answer to one question.** Summarizing a PDF link and answering a question about a PDF both appear in the description.

**PDFs are using up your usage limit.** Saving tokens in that situation is the remaining stated purpose. Tokens are the units in which a model's text is counted. The listing claims that when the user pastes a link and Claude reads the text, the cost is on average about half the tokens of an attached PDF.